**Order of stream and message in a Managed Agents custom tool loop**

Which comes first in a Python streaming loop with custom tools for Claude Managed Agents, the user's message or the event stream? The stream does. The `user.message` that gives the agent its task is sent only once the stream is live, and the loop then iterates over events such as `agent.custom_tool_use`. The line that opens it, using the SDK's beta namespace, is `with client.beta.sessions.events.stream(session.id) as stream:`.